`tfcompat serve NEW` is the command used to reproduce a finding from `tfcompat`, the breaking-change tool in anthropics/terraform-provider-anthropic, where NEW is the changed checkout. Run it from the stage's workspace under `-work/new/`; a `parts/` file is found in `<stage>-parts-new/`. It prints an `export` line. Open a second shell in the same directory, run that line, and then run one of these:

```sh
terraform validate
terraform plan -refresh=false
```

For a finding from the `destroy` stage, add `-destroy`.